**Q: I figured a token is a token across the Haiku family, so my spreadsheet of prompt sizes should hold for Claude Haiku 5.5. True?**

No. Claude Haiku 5.5 uses a newer tokenizer (the component that splits text into tokens), the same one as Claude 4.7 and later models. Identical text comes out at approximately 30 percent more tokens than on Claude Haiku 4.5. The exact increase depends on the content, so recount your real prompts instead of multiplying every row by one factor. Then revisit your `max_tokens` values and cost estimates. The shape of requests and responses doesn't depend on the tokenizer; what shifts is anything you measure or budget in tokens.